**Anatomy of a `str_replace_based_edit_tool` call**

A `str_replace_based_edit_tool` call is a `tool_use` content block in a Claude Messages API response, and it always follows this outline:

```json
{
  "type": "tool_use",
  "id": "toolu_...",
  "name": "str_replace_based_edit_tool",
  "input": {"command": "...", "path": "..."}
}
```

The `input` object holds `command` and `path`, along with whichever fields the particular command defines, such as `old_str` and `new_str` for a replacement. For this text editor tool (type `text_editor_20250728`), `command` must be exactly `view`, `str_replace`, `create` or `insert`.